**Incident review: a pilot customer linked an organization that couldn't be billed**

*Background.* Our app uses Linked billing (beta, part of Claude Platform OAuth), which lets a customer's Claude organization pay for the Claude usage that the app generates.

*What happened.* A pilot user started approval on a laptop whose browser was signed in to her personal Claude account. That account had only a Claude subscription and belonged to no Claude Platform organization, so the approval page offered **Set up Claude Platform**. She clicked it, created an organization in the Claude Console, came back to the approval and finished. Every request billed to the new organization then failed with `user_profile_not_billable`.

*Why.* We had passed her work email in the OpenID Connect parameter `login_hint` and added `prompt=select_account`, expecting the work account to be chosen. Neither parameter changes the account. The page on `auth.claude.com` works with whichever Claude account the browser is signed in to and offers that account's organizations only. The billing error followed because the newly created organization had no billing set up, and requests get that error until it does.

*A missed cue.* She expected to pick her employer from a list. The **Select an organization** screen is skipped for anyone who belongs to just one Claude Platform organization, and an organization with nothing but a Claude subscription isn't counted as one. The screen's absence therefore says nothing about whether the account is the right one.

*Changes.*
1. Our instructions now tell users to read the signed-in account that the approval page displays and to switch accounts there if it is wrong.
2. They also mention that the page can ask an already signed-in person to sign in again.
3. We removed both parameters.